**Q: Exact header line for a TRES bulk transaction CSV?**

The `tres-upload-tx-header-validation` skill in the TRES Finance plugin for Claude Code gives this header row for the TRES Finance bulk transaction CSV upload:

```
Year,Month,Day,Time,Organizational Wallet,Participating Wallet,Network,Direction,Financial Action,Asset Identifier,Amount,Fiat Value,Fiat Currency,Transaction Hash,Transfer ID,Function Name,Method ID
```

It has 17 columns, starting with `Year` and ending with `Method ID`. Copy it exactly and keep the order, because TRES validates the row against these display names and fails the upload with a "Missing required column(s): ..." error when the names are wrong. `Fiat Value` is the one optional column, though the skill says to keep it in the header anyway.